To run OAuth, a Zoom App has to identify itself, exchange tokens and name a callback URL. The partner-built Zoom plugin, kept in the anthropics/knowledge-work-plugins repository on GitHub, assigns one required `.env` key to each of these needs in its Zoom Apps SDK environment variables reference. OAuth and app identity come from `ZOOM_APP_CLIENT_ID`. The token exchange uses `ZOOM_APP_CLIENT_SECRET`. The callback URL is held in `ZOOM_APP_REDIRECT_URI`. Of the six standard keys that the reference lists, these three are the only ones whose "Required" column reads "Yes".